**Claude asks for data, and the script just stops**

Rafael's Python script for a bike-rental shop gets a reply from the Claude Messages API asking to look up a booking, then ends without an answer. He needs a tool-use loop.

Each turn, he appends the response `content` as an assistant message, collects the `tool_use` blocks, runs each tool, and returns one user message of `tool_result` blocks. The loop in the Claude Cookbook's cost optimization guide (August 9, 2026) stops when a terminal decision tool is called, when no tools are called, or at `max_turns`, which defaults to 6. `TERMINAL` holds his decision tool names, and `execute_tool` is his own function.

```python
for turn in range(1, max_turns + 1):
    r = client.messages.create(model=MODEL, max_tokens=4096,
                               tools=TOOLS, messages=messages)
    messages.append({"role": "assistant", "content": r.content})
    calls = [b for b in r.content if b.type == "tool_use"]
    if not calls or any(tu.name in TERMINAL for tu in calls):
        break
    messages.append({"role": "user", "content": [
        {"type": "tool_result", "tool_use_id": tu.id,
         "content": execute_tool(tu.name, tu.input)}
        for tu in calls
    ]})
```